**Q: I'm starting a server with the MCP TypeScript SDK and can't work out the import paths. Also, is there somewhere to give the model general advice about which tool to call first?**

Both appear in the remote HTTP scaffold of the `build-mcp-server` skill, from Anthropic's mcp-server-dev plugin. `McpServer` comes from `@modelcontextprotocol/sdk/server/mcp.js`, and `StreamableHTTPServerTransport` comes from `@modelcontextprotocol/sdk/server/streamableHttp.js`. The constructor takes two objects: the first holds `name` and `version`, and the second holds `instructions`, a string of tool-use hints.

```typescript
import { McpServer } from "@modelcontextprotocol/sdk/server/mcp.js";
import { StreamableHTTPServerTransport } from "@modelcontextprotocol/sdk/server/streamableHttp.js";

const server = new McpServer(
  { name: "my-service", version: "0.1.0" },
  { instructions: "Prefer search_items before calling get_item directly — IDs aren't guessable." },
);
```

In this example, the hint directs the model to the search tool before the fetch-by-ID tool, because item IDs cannot be guessed.